**How does Research in Claude go about a question? One big search, or something else?**

It runs a series of searches. Anthropic's April 15, 2025 announcement says that in Research, Claude operates agentically, which here means that it steers the investigation itself. Claude conducts multiple searches, each building on the earlier ones, and determines what to investigate next as it goes. It also explores different angles of the user's question automatically and works through open questions systematically. The result, according to Anthropic, is a thorough answer with citations that are easy to check.